An administrator who adds an `https://` route to an MCP tunnel in Claude Enterprise has to adjust the proxy settings, either by setting `upstream.tls.include_system_cas` to `true` or by pointing `upstream.tls.ca_file` at a mounted CA bundle. Such changes go under `gateway.config` in the chart values, or in `config/mcp-proxy.yaml` on Docker Compose. A route here is the line that maps a name to an MCP server's internal URL. For looking up proxy settings and chart values, the reference page to open is the one titled Configuration.